MCP binary content handling in Claude Code was improved in version 2.1.69 (March 5, 2026). MCP tools that returned PDFs, Office documents or audio began saving the decoded bytes to disk with the correct file extension, where they had previously dumped raw base64 into the conversation context. The WebFetch tool changed in a related way and started saving binary responses alongside its summary.